**Customer-managed key for EFS: create, register, select**

A customer-managed key encrypts an Enterprise Frontier Safeguards (EFS) workspace's data with a key you own. EFS is in beta on Claude Platform, and the key is optional: without it, an Anthropic-managed key is used.

1. Create the key in your own key management service.
2. On the Claude Console's Data retention page, select **Organization** and register the key under **Encryption keys**.
3. Choose it under the workspace's **Encryption key** setting.

Attaching the key is permanent.